Rehearsing a discovery call, getting ready for a customer escalation and practicing a hard feedback conversation all call for a counterpart who listens, pushes back and holds to a role. AI personas play that counterpart for sales reps, customer success teams and leaders in Yoodli, a secure, experiential learning platform built around AI sales roleplays. The company behind it is a software startup in North America, and the product runs on the Claude Platform. Its purpose is to let enterprise teams work through high-stakes conversations ahead of the real event.